A terminal app for practicing Portuguese needs to show the learner what Claude wrote, while dictionary lookups run behind the scenes. Looping over the reply in Go, the developer finds that each item is a general-purpose value and cannot tell the sentences from the lookups.

Items in `resp.Content` have the type `ContentBlockUnion` in the Claude Go SDK. That type is a flattened struct, not the concrete variant, so the code calls `AsAny()` to get the real one and then asserts it to `anthropic.TextBlock`:

```go
for _, block := range resp.Content {
    if text, ok := block.AsAny().(anthropic.TextBlock); ok {
        fmt.Println(text.Text)
    }
}
```

When `ok` is true, `text.Text` holds Claude's words. Blocks of other kinds, including tool calls, fail the assertion and are skipped by this loop.